**`GH_TOKEN` and the GraphQL restriction of the GitHub proxy**

`GH_TOKEN`, set to a token of your own, doesn't lift the GraphQL restriction in Claude Code cloud sessions. The GitHub proxy, which handles GitHub operations in Anthropic-hosted environments, rejects requests to GitHub's GraphQL endpoint with a 403, and the restriction covers every request through the proxy regardless of the credentials you supply. As a result, Claude can't reach GitHub APIs that exist only in GraphQL, such as Projects v2, through the proxy.